"Resend until it finishes" has no natural end if a Claude API turn using server-side tools keeps pausing. Counting the retries solves this: allow a fixed number, such as 5, and afterwards raise an error like Python's `RuntimeError("giving up: turn still paused after 5 resumes")`. Every piece of code that resumes `pause_turn` responses should have such a limit. That includes an existing agent loop that handles the stop reason by appending and resending, which can skip a separate resume block but not the count.